`secret` (`Secret` in C# and Go) is a field of the work item that a self-hosted Claude Managed Agents worker claims. It matters for memory stores (beta): while memory support is enabled on the worker, a work item lacking `secret` fails if its session has stores attached. The worker doesn't fall back to running the session without memory. If your own code launches the worker, forward the work item's secret to it.